`issuer_url` ties an Anthropic federation issuer to one Microsoft Entra tenant, so every tenant you federate with the Claude API needs a record of its own. Entra publishes an OpenID Connect (OIDC) discovery document at that URL, which is why `jwks` uses discovery mode. `name` labels the record, and `max_jwt_lifetime_seconds` is `86400` for Azure managed identities, at the price of a leaked token staying exchangeable longer.

```json
{
  "name": "azure-prod-tenant",
  "issuer_url": "https://login.microsoftonline.com/<TENANT_ID>/v2.0",
  "jwks": { "type": "discovery" },
  "max_jwt_lifetime_seconds": 86400
}
```